`oauth_exchange`, as the value of `inference.credentials.supplier`, activates the short-lived model gateway token settings on a self-hosted Claude Managed Agents server; under any other supplier they do not apply. It requires `inference.credentials.assertion.url`, the URL of an HTTP callback that returns a signed assertion. The `inference.credentials.exchange.*` keys are optional as a group. When they are absent, the gateway receives what the callback returned.

```yaml
inference:
  credentials:
    supplier: oauth_exchange
    assertion:
      url: https://assertions.example.com/sign
      auth:
        type: bearer_file
        token_file: /path/to/token
```